"Open Questions for Team Discussion" is a heading in the guideline template of the Brand Voice plugin, which Tribe AI built for Claude Cowork. It lists the ambiguities that need a decision from the team, sorted into three tiers. High Priority questions block guideline completion. Medium Priority questions are those whose answers improve quality. Low Priority questions are nice to have. All three tiers use the same entry format.

```
### High Priority (blocks guideline completion)
### Medium Priority (improves quality)
### Low Priority (nice to have)
```